Truncating at a fixed length was the quick fix in a wind-farm financing tool. When a project's land leases, turbine supply contract and power purchase agreement were sent to Claude together through the Claude API, the text was larger than Claude's context window (the amount of text that fits in a request), so the developer cut off the end. Every clause in the later documents disappeared from the summary.

Meta-summarization replaces the cut. It is a chunking method for a long legal document, or a set of related documents handled at once, that surpasses the context window:

1. Break the text into smaller, manageable chunks.
2. Have Claude process each chunk separately, producing one summary per chunk.
3. Combine the chunk summaries into one meta-summary of the whole.

Each part of the project bundle gets its own request, and the final request works from the chunk summaries instead of the full text.